Halfway through a spoken chat with Claude about weekend staffing, a bakery owner drifts into a harder question: whether to open a second shop. She wants a model suited to the harder problem but does not want to hang up and begin again. Since the July 23, 2026 update, voice mode in the Claude apps lets a user switch models mid-conversation from the model picker. On her paid plan she can move from Claude Haiku to Claude Sonnet or Claude Opus, which Anthropic describes as designed for hard problem-solving, and keep talking. She may worry that the change will make the exchange drag. Anthropic says voice mode uses the fastest version of whichever model is selected so that the conversation runs smoothly.